**Q: I figured I could list an MCP server in `mcp_servers` and skip the toolset, or maybe define two toolsets for one server. Is either allowed?**

Neither fits the rule. In the beta MCP connector for the Claude Messages API, the `name` of each Model Context Protocol (MCP) server must be referenced by exactly one MCP toolset, the `tools` entry that configures that server's tools. The reference is made through `mcp_server_name`. For a server named `example-mcp`:

```json
{"type": "mcp_toolset", "mcp_server_name": "example-mcp"}
```

Zero toolsets is too few and two is too many. If you wanted two so that tools could have different settings, use the per-tool `configs` object inside the single toolset.